Claude for Word, Anthropic's Microsoft Word add-in for Pro, Max, Team, and Enterprise plans, can be asked to build out investment memos and finance writeups. One example prompt drafts prose from an uploaded file: "Draft the Investment Thesis section with three points, pulling the numbers from the uploaded 10-K." Another fills in a table: "Populate the summary table with revenue, gross margin, and FCF for the last three years." The add-in is not recommended for replacing financial judgment.